To design a progress indicator for a chess club's tournament-report editor, a developer needed to know what happens between "fix the standings" and the final answer. A session with the Claude API's text editor tool (`text_editor_20250728`, named `str_replace_based_edit_tool`), here with `claude-opus-5-6`, has six steps.

1. The application sends a Messages API request holding the tool and a user prompt.
2. Claude issues a `view` command, inside a `tool_use` content block, to examine a file or directory.
3. The application runs that command and returns the output in a `user` message with a `tool_result` content block.
4. Claude might request a modification with a command such as `str_replace` or `insert`.
5. The application makes the edit and returns the results.
6. Claude explains what it found and what it changed.

Steps 3 and 5 are the developer's code, because the tool runs client-side.